**A successful upload can still open an access gap**

Your CI job uploads a plugin build through the Claude Enterprise Plugins API, the call succeeds, and the build becomes the served version. With content scanning on, members have now lost the plugin, because API uploads do not hold back for their background scan. Access returns only once `content_scan` on that version shows `completed` and either `pass` or `warn`. The preventive measure has to come first and cannot be reversed: pin the plugin before uploading, so members stay on their current version during scanning.